**Test plan for a production Inference hooks server (Python)**

Protocol tests show that an AI security server can exchange verdicts with Anthropic through Inference hooks, a feature for Claude Enterprise organizations only. This plan adds one test for each of the four design choices that go beyond the protocol: deduplicating on `webhook-id`, recording verdicts with `reference_id`, optional always-allow archiving, and user-facing `deny_reason` text.

**Test A, repeated delivery.** Send two requests with the same `webhook-id` header and expect a single stored record. Anthropic's one retry, made only when the connection attempt fails, reuses the original `webhook-id` and signature, so the header serves as an idempotency key.

**Test B, join.** Deny a request, then confirm that the stored verdict holds the `reference_id` that the server returned.

**Test C, archive mode.** If you capture transcripts without policing them, feed the handler varied content and assert that the response never changes and that each frame is saved afterward. The handler under test looks like this, where `save_frame` is your own function:

```python
def do_POST(self):
    frame = self.rfile.read(int(self.headers.get("Content-Length", 0)))
    verdict = b'{"action": "allow"}'
    self.send_response(200)
    self.send_header("Content-Type", "application/json")
    self.send_header("Content-Length", str(len(verdict)))
    self.end_headers()
    self.wfile.write(verdict)
    save_frame(self.headers.get("webhook-id"), frame)
```

As shown, it accepts unsigned requests; add signature verification before you enforce.

**Test D, message length.** Assert that every `deny_reason` your rules can produce fits in 500 characters. The blocked user sees that text, truncated at that length, so a longer message loses its ending. Have a reviewer outside the team confirm that each message is addressed to the user and actionable.